`autoUpdaterEnforcementHours` sets when Claude Desktop force-installs a downloaded update while auto-updates are enabled, and some rules hold whether it is set or unset. The forced restart waits while Claude is mid-task on the device or while the update server doesn't answer. On macOS outside third-party (3P) deployments, Claude closes instead of restarting if the keychain is still locked and the device is locked or idle. An update usually installs sooner than the window, after 10 minutes with no window in use or task running.